**Checking whether a new prompt is actually better**

Lena, a product manager, rewrote her routing agent's instructions, tried three tickets by hand and liked the results. She has no way to see whether another category got worse.

The Claude Cookbook tutorial on Claude Managed Agents prompt versioning and rollback (published April 7, 2026, Python SDK, default model `claude-sonnet-5-5`) shows a repeatable check. It uses a labelled test set of 20 support tickets across 4 teams, five per team. Each ticket runs through its own session pinned to the version under test:

```python
session = client.beta.sessions.create(
    agent={"type": "agent", "id": AGENT_ID, "version": version},
    environment_id=ENV_ID,
)
```

The predicted team is compared with the label, and accuracy is tallied per team. Scoring v1 and v2 this way exposes regressions. In the tutorial's run, billing fell from 4/5 to 2/5 under v2 while api-platform, auth and dashboard stayed at 5/5.